How much of a Claude Opus 5.5 migration plan can a game studio reuse? Its quest-dialogue generator runs on Claude Opus 5.6, names `claude-opus-5-5` as its backup for declined requests, and is heading to Claude Fable 5.2.

Most of it. Claude Opus 5.6 has the same prices, rate limits and default effort as Claude Opus 5.5, so the studio follows the Opus 5.5 steps and treats `claude-opus-5-6` as the ID to replace with `claude-fable-5-2`. One test can be skipped: code that passes the prefix check (the check for edits to earlier turns) on Claude Opus 5.6 needs no retest, because Claude Fable 5.2 checks for the same edits. The backup has to change, though. Replace `claude-opus-5-5` with one of Claude Fable 5.2's permitted fallback targets. Thinking blocks across model switches and structured outputs limits also differ and should be planned for first.